**Renaming and moving pages in a Redocly project: which Claude skill?**

Use `redocly-authoring`, one of the skills in the Redocly plugin listed in the Claude marketplace. It applies whenever content in a Redocly project is being written or changed. Adding, moving and renaming pages all fall under it, and so does choosing file names and URLs. The skill also covers links and images, page titles and front matter, and Markdoc tags. API reference docs rendered from a description such as OpenAPI are the subject of a separate skill in the plugin, `redocly-api-docs`.